A clinical development lead notices that a rival drug on the same target as his own was discontinued in Phase III. He assumes it must rank among the top threats.

It does not under the asset-comps skill in Anthropic's anthropics/life-sciences repository. The skill gives each competitor a threat level from 1, the highest priority for research, to 4. A competitor that fits several levels gets the highest one its target, mechanism class or stage reaches, although "ahead of the subject asset" (the drug being analyzed) applies only to programs with the same target or mechanism class.

Withdrawn, discontinued or failed programs are the exception. They are never Level 1, whatever their target or stage. They sit at Level 4, or at Level 2 if their failure bears directly on the subject asset. His discontinued rival ranks Level 2 at most.